Claude for Work appealed to Canva partly because of its enterprise-ready nature, which Anthropic's customer story calls a crucial factor. Samantha Garrett, who heads Canva's internal AI Solutions team, said, "We felt Claude was built enterprise-first, with all the features we truly care about." She added that although it was very early days for the product, Canva was impressed by its roadmap and saw it as something that would continue to evolve in line with what Canva needed.